Reveal Tunnel Token and Rotate Tunnel Token are the two tunnel token endpoints in the Claude platform's Tunnels API. Both use the POST method, and both take the tunnel's identifier in the path as `{tunnel_id}`.

```
POST /v1/tunnels/{tunnel_id}/reveal_token
POST /v1/tunnels/{tunnel_id}/rotate_token
```

These endpoints belong to a research preview that may change without a deprecation period, and they require the `anthropic-beta: mcp-tunnels-2026-06-22` header.